An astronomy club's volunteer maintains a Python question-and-answer bot for members. A teammate's note says to try one of Claude's experimental features, but gives neither the string that enables it nor the place to put it.

The feature is context editing, a beta on the Claude API. Its beta name doesn't match those words: it is `context-management-2025-06-27`. With the Python SDK, the request goes through the beta namespace and lists that name in `betas`, and the SDK sends it as the `anthropic-beta` header.

```python
client = Anthropic()

response = client.beta.messages.create(
    model="claude-opus-5-6",
    max_tokens=1024,
    messages=[{"role": "user", "content": "Hello, Claude"}],
    betas=["context-management-2025-06-27"],
)

print(response.content)
```

The reply from `claude-opus-5-6` is read from `response.content`. As a beta, context editing is experimental and may have breaking changes with notice, be deprecated or removed, have different rate limits or pricing, or be missing from some regions.